# Decision guide: are the inputs for Task 4 charts in place?

Before charting begins in Task 4 (Chart Generation) of the initiating-coverage skill, in Anthropic's anthropics/financial-services repository, four inputs have to be checked. The 25 required charts split as 9 from Task 1 (Company Research), 8 from Task 2 (Financial Model), 6 from Task 3 (Valuation) and 2 from external data. Producing all 25 needs all three tasks complete plus external data access. If a task is unfinished, the skill says to stop and tell the user which task must come first, without making placeholder charts.

**If the question concerns a company-profile chart,** open the Task 1 research. Its Company Overview part feeds chart_05, Company History feeds chart_06 Key Milestones, Management Team feeds chart_07 Org Structure, Products & Services feeds chart_08 Product Portfolio, and Customers & Go-to-Market feeds chart_09 Customer Segmentation.

**If the question concerns a valuation chart,** check the Task 3 tabs:

- The Sensitivity Analysis tab supports chart_28 DCF Sensitivity, which is mandatory. DCF means discounted cash flow.
- The DCF tab's Enterprise Value components support chart_29 DCF Waterfall.
- The Comparable Companies tab supports chart_30 Trading Comps Scatter and chart_31 Peer Multiples.
- The Valuation Summary tab supports the mandatory chart_32 Valuation Football Field and chart_33 Price Target Scenarios. Chart_33 has a fallback, since it can be calculated from scenarios.

**If the question concerns market history,** the data lies outside the workbook. Chart_01 Stock Price Performance accepts Yahoo Finance, Bloomberg or Alpha Vantage. Chart_34 Historical Valuation Multiples lists only Yahoo Finance and Bloomberg, which supply historical P/E and EV/EBITDA.